Verification through an Anthropic program, for example the Cyber Verification Program, is the condition for using one of the two 5.2 models that share the same capabilities. An organization starts the process by contacting its Anthropic account team or by applying to whichever verification program fits its use case. The gated model is Claude Mythos 5.2, requested as `claude-mythos-5-2`, and the model whose capabilities it equals is Claude Fable 5.2.